first-customers is a component of Meerko, the outbound email plugin listed on the Claude marketplace. It takes the user's website as its starting point. From there, the listing says, it finds 10 companies that could buy from the user and identifies who to talk to at each one. Like the plugin's other four components, first-customers uses the Meerko MCP (Model Context Protocol) server.